A loop in which one agent critiques and another revises can keep running long after quality has leveled off, with the evaluator raising minor issues and the generator making small tweaks at growing expense. Anthropic's guard against this is to define a maximum number of iterations and specific quality thresholds before starting. That advice, summed up as "Know when good enough is good enough," is the pro tip for evaluator-optimizer workflows in Anthropic's March 5, 2026 workflow patterns article.